The full output of `policy-diff`, a skill in the regulatory-legal plugin of Anthropic's claude-for-legal repository, follows a fixed order. A work-product header, which differs by the user's role, comes first. Next are the regulation, its effective date and the number of requirements extracted. A bottom line states how many gaps need action by what date and names the top 3. After that come a summary table, detailed diffs, new policies needed and no-gap requirements. The summary table has this shape:

```markdown
| # | Requirement | Policy affected | Gap | Owner |
|---|---|---|---|---|
| 1 | [short] | [policy name or "none"] | None/Partial/Full | [name] |
```